**Why does the terminal matter when recovering from a failed second tunnel client? I was about to open a fresh SSH session to the Docker Compose host. This is a Claude Enterprise MCP tunnel connect token switch.**

Stay in the original shell. The recovery commands, `docker logs "$NEW"` and `docker rm -f "$NEW"`, depend on `$NEW`, the container ID of the second tunnel client. That variable was set in the shell where you started the second client:

```bash
OLD=$(docker compose ps -aq tunnel-client)
docker compose up -d --no-deps --no-recreate --scale tunnel-client=2 tunnel-client
NEW=$(docker compose ps -aq tunnel-client | grep -v "$OLD")
```

All steps of the switch run in one shell, and the recovery continues in that same shell.